Museum audio guides are this studio's business, and each client museum buys cloud services from a different vendor. The studio's generator needs exhibit descriptions in one exact JSON shape. Its developer kept a hand-written repair script, assuming that schema-constrained replies existed only on Anthropic's own endpoint.

Claude's structured outputs feature, which constrains a response to a JSON schema, has stable status on each of these platforms:

- Claude API
- Amazon Bedrock, including bedrock-runtime
- Claude Platform on AWS
- Claude Models on Google Cloud, both Anthropic managed and Google managed
- Microsoft Foundry

A museum on AWS, Google Cloud or Foundry can therefore be served with the same feature. Supported models include `claude-opus-5-6`, `claude-sonnet-5-6` and `claude-haiku-5-5`. The generator should still parse the JSON only when `stop_reason` is `end_turn`, since output under another stop reason might not match the schema.